Imagine connecting Claude to tool servers from two different companies. For the first server, the developer follows the directions its company provides, and for the second, the directions from the second company. Each server should be trusted, with its security practices and terms reviewed, before it is connected. The Anthropic MCP connector API is used to reach both of these remote MCP servers from the Claude API, while the directions for each are its server-specific connection instructions.